**How an agent enters a live customer session with Zoom's Cobrowse SDK**

To get an agent into a customer's active cobrowse session, a Zoom integration relies on two things: a PIN and a token carrying the agent role. This way of joining is called agent integration. The description comes from the Zoom plugin, a partner-built Claude plugin for planning, building and debugging Zoom integrations, which lives under `partner-built/zoom-plugin` in the `anthropics/knowledge-work-plugins` GitHub repository. Its `cobrowse-sdk` skill, which covers the Zoom Cobrowse SDK, states the behavior in one line: "Agent integration joins an active customer session by PIN using an agent-role token."